**Unsure about a Claude tier? Leave it in the grid**

Testing a Claude tier that turns out too costly wastes little in an eval-driven cost search: the first probe is its least expensive cell, and even a failing result eliminates an entire effort column. Leaving out a tier that should have been tested produces no warning at all, and the sole route to noticing it is the extension trigger that can fire after a top-row fail. Because the two errors are so unequal, the cost-plausibility screen is deliberately one-sided in favor of keeping tiers.